A team lead assumed her fastest programmer would be the first to take up AI assistance, yet he is holding back while a quieter colleague uses it daily. DoorDash co-founder and CTO Andy Fang described this pattern in an Office Hours interview with Boris Cherny, creator of Claude Code at Anthropic. Fang said it is hard to predict who the early adopters and power users of coding agents, such as Claude Code, will be. His explanation was that coding agents are very disruptive to a person's workflow. Some people who might be very productive in their current setup are initially resistant, while others "who you would not have guessed" embrace the tools. Fang made the point while agreeing with Cherny's usual advice to give everyone access instead of starting with a pilot group.